# Worked example: generating a landing page with the full aesthetics prompt

The Claude Cookbook guide "Prompting for frontend aesthetics" (October 21, 2025) starts from one finding: Claude has strong design capabilities but defaults to safe, generic choices. Three techniques reliably produce more distinctive output: targeting specific design dimensions, referencing concrete inspirations, and explicitly avoiding common defaults. The guide's full aesthetics prompt, `DISTILLED_AESTHETICS_PROMPT`, applies all three to typography, color, motion and backgrounds.

The guide's notebook uses the Anthropic Python SDK and calls `claude-sonnet-5-5`. The code below is condensed: the live display is removed and both prompts are abridged.

````python
import os, re, webbrowser
from datetime import datetime
from pathlib import Path
from anthropic import Anthropic

client = Anthropic(api_key=os.environ.get("ANTHROPIC_API_KEY"))

def generate_html_with_claude(system_prompt, user_prompt):
    full_response = ""
    with client.messages.stream(
        model="claude-sonnet-5-5",
        max_tokens=64000,
        system=system_prompt,
        messages=[{"role": "user", "content": user_prompt}],
    ) as stream:
        for text in stream.text_stream:
            full_response += text
    matches = re.findall(r"```(?:html)?\s*(.*?)\s*```", full_response, re.DOTALL)
    if not matches:
        raise ValueError("Failed to extract HTML from Claude's response.")
    os.makedirs("html_outputs", exist_ok=True)
    filepath = f"html_outputs/{datetime.now().strftime('%Y%m%d_%H%M%S')}.html"
    with open(filepath, "w") as f:
        f.write(matches[0])
    webbrowser.open(f"file://{Path(filepath).resolve()}")
    return filepath

BASE_SYSTEM_PROMPT = """
You are an expert frontend engineer skilled at crafting beautiful, performant frontend applications.
...
CRITICAL: You must wrap your HTML code in triple backticks with html language identifier
...
"""

DISTILLED_AESTHETICS_PROMPT = """
<frontend_aesthetics>
You tend to converge toward generic, "on distribution" outputs. In frontend design, this creates what users call the "AI slop" aesthetic. Avoid this: make creative, distinctive frontends that surprise and delight.
...
</frontend_aesthetics>
"""

USER_PROMPT = "Create a SaaS landing page for a project management tool"

generate_html_with_claude(BASE_SYSTEM_PROMPT + "\n\n" + DISTILLED_AESTHETICS_PROMPT, USER_PROMPT)
````

The last line shows how a design prompt is applied. It is joined to the base system prompt with a blank line (`"\n\n"`), and the combined string becomes the system prompt while the request stays in the user message. In the guide's example run, the SaaS landing page took 98.2 seconds, was saved as `html_outputs/20251021_101010.html`, and opened in the browser.

The full prompt works well as a general-purpose baseline. When more targeted control is needed, the guide recommends isolated prompts, which address one design dimension or lock in one theme.